# Everyday Work in Claude Code: Recipes and Orientation

Claude Code's common workflows fall into six groups. Prompt recipes handle daily tasks. Resuming previous conversations lets one task stretch across several sittings. Parallel sessions with worktrees keep concurrent edits from colliding. Planning before editing gives you a chance to review the approach before Claude begins the work. Delegating research to subagents keeps your main context clean. Piping Claude into scripts serves CI and batch processing.

A prompt recipe is a pattern of requests for a familiar job, such as exploring unfamiliar code, debugging, refactoring, writing tests or creating pull requests. Every recipe works in any Claude Code surface, and its wording is meant to be adjusted to your own project.

## The codebase overview recipe

The recipe for someone who has just joined a project begins in the terminal. Move to the project root, substituting your real path, and launch Claude Code:

```bash
cd /path/to/project
claude
```

The first request asks for the big picture:

```text
give me an overview of this codebase
```

Three follow-up questions then look at particular components:

```text
explain the main architecture patterns used here
```

```text
what are the key data models?
```

```text
how is authentication handled?
```

This order reflects the general advice for exploring a new codebase in Claude Code, which is to open with broad questions and then narrow toward specific areas. Two further requests are useful during orientation. One asks Claude about the coding conventions and patterns that the project follows, and the other asks for a glossary of project-specific terms.